**Having a model play the MCP server in a plugin eval**

When a fixed reply is too rigid, a Claude Code plugin eval mock can have a model improvise the server's answers from instructions you write in the mock body. The judge model (`--judge-model`) does the answering, so replies differ from run to run and shift if you swap judges. Each run allows four times the case's `max_turns` in such calls, shared across these mocks, and exceeding that ends the run at score 0. Enable this in `claude plugin eval` (v2.1.269 or later) with `type: agent`.

```markdown
---
type: agent
---

Reply as the tracker server would.
```